Should a busy wallet's activity be summarized once a day or once a month? A finance lead at a staking operator faces that question for two groups in TRES Finance: one holds about 3,000 sub-transactions, the other about 120. The `tres-rollup-rules` skill in the TRES Finance plugin for Claude Code decides by volume. A rollup rule consolidates matching sub-transactions into one entry per interval, and the skill sets that interval to DAY for high-frequency groups of more than about 500 sub-transactions and to MONTH otherwise. Her larger group would therefore get a daily rule and her smaller group a monthly one. The threshold of 500 is approximate in the skill, which writes it as ">~500 sub-txs".